**How do I take my bucket off a workspace in the Claude Console?**

You do it by changing which card the workspace has selected. Open the workspace's Data retention page, move the selection away from the **Enterprise Frontier Safeguards** card, and save. Choose the replacement with its effects in mind, because one option re-enables Anthropic Human Review by default: the **Anthropic managed** card. These steps are for customer-owned Amazon S3 storage in Enterprise Frontier Safeguards, which Claude Platform offers in beta.